**Store changed, sandbox changed: which copy the worker keeps**

The conflict row "Changed / Changed" applies to memory stores attached with `access: "read_write"` in Claude Managed Agents self-hosted sandboxes (beta). It covers a memory that was modified in the store and also modified in the sandbox since the worker last synced. At the next sync, the worker overwrites the local file with the store's version. The agent's modification is lost despite its tool call having succeeded, and the agent is not informed. Only a warning in the worker's log records it.